On Claude Haiku 4.5, code could write the first words of the model's reply itself, provided thinking was off, by placing them in a closing assistant turn. Someone migrating might expect `thinking: {"type": "disabled"}` to preserve that option on Claude Haiku 5.5. It does not: the Messages API responds with a 400 error whether thinking is on or off, and the fix is to make the last entry in `messages` a user turn. The unsupported technique is called assistant prefill.